The Claude Cookbook notebook "latency optimization on the Claude API" is a runnable notebook that builds a latency eval for a sample agent. Latency is the time a model takes to process a prompt and generate its output, and an eval is a test that measures a property such as that one. The notebook is published at https://platform.claude.com/cookbook/latency-optimization-latency-optimization, and a developer can follow along by running it.